# Which Zoom WebSocket event answers which question

An integration that listens to Zoom WebSockets has several events to choose from when something stops or changes. This guide draws on the WebSockets event reference in the partner-built Zoom plugin, part of Anthropic's knowledge-work-plugins repository. The fields named are those in its sample payloads, where `payload.object` is the event-specific data.

**Has the whole meeting finished?** Use `meeting.ended`, triggered when a meeting ends. Its sample object offers `id`, `uuid`, `host_id`, `topic`, `start_time`, `end_time` and `duration`.

**Has it begun?** That is `meeting.started`, triggered when a meeting begins. The sample has `id`, `uuid`, `host_id`, `topic`, `type`, `start_time` and `timezone`. It shows `type` and `timezone`, which the `meeting.ended` sample lacks, and it has no `end_time` or `duration`.

**Did one person leave?** Choose `meeting.participant_left`, which fires when a participant leaves the meeting. The answer lies in a nested `participant` object with `id`, `user_name`, `leave_time` and `leave_reason`; the sample reason reads "left the meeting".

**Did cloud recording stop?** Listen for `recording.stopped`. It is triggered whether the recording was paused or ended, so the event name does not separate the two cases. The sample object contains `id`, `uuid`, `recording_start` and `recording_end`.

**Were the settings edited, and what did they say before?** The event for changed meeting settings is `meeting.updated`. In the sample, `payload.object` holds the meeting's `id` with the new `topic`, "Updated: Weekly Team Sync", and its sibling `payload.old_object` keeps the earlier `topic`, "Weekly Team Sync".